Equal-length slices keep chopping Omar's travel articles mid-word, yet grouping text by meaning looks like too much engineering for his two-person startup. His app retrieves article pieces into prompts for Claude on Vertex AI, a RAG (Retrieval Augmented Generation) design.

Sentence-based chunking offers a good middle ground. In Python:

```python
import re

def chunk_by_sentence(text, max_sentences_per_chunk=5, overlap_sentences=1):
    sentences = re.split(r'(?<=[.!?])\s+', text)
    chunks = []
    start_idx = 0
    while start_idx < len(sentences):
        end_idx = min(start_idx + max_sentences_per_chunk, len(sentences))
        current_chunk = sentences[start_idx:end_idx]
        chunks.append(' '.join(current_chunk))
        start_idx += max_sentences_per_chunk - overlap_sentences
        if start_idx < 0:
            start_idx = 0
    return chunks
```

The regular expression splits at whitespace that follows a period, exclamation mark or question mark. Each group of sentences is joined with spaces into one chunk. `start_idx` then advances by `max_sentences_per_chunk - overlap_sentences`, so the defaults give chunks of up to five sentences and move forward four at a time.